Seeing an elicitation answer echoed in the response to a send-events request does not prove that Claude Managed Agents on Amazon Bedrock (beta) used it, because that response includes the event whether or not the answer was applied. To find which answer to an MCP server's `agent.mcp_elicitation` request took effect, check the event list, where only the applied `user.mcp_elicitation_response` event is kept.